In Idira Secure AI Agents, the Palo Alto Networks plugin that connects Claude to MCP servers and databases, Idira handles sign-in and holds the credentials. Three credential types are named: PAT, OAuth and API key. The plugin's listing says that, as a result, nothing sensitive sits in Claude's configuration or on a user's laptop.